A union organizer is skeptical of apps that coach workers one at a time, since she has seen gains come from people acting together. Ai-jen Poo, co-founder and president of the National Domestic Workers Alliance (NDWA), drew the same distinction when speaking about Ask Aya, NDWA's support tool for domestic workers built on Claude. "There is a level of empowerment that can be achieved individually and supported by technology," Poo said. "But there is a different level of impact that can be achieved in community." Her statement grants that a tool like Ask Aya helps a single nanny, cleaner, or home care worker, for example with drafting a raise request, while holding that community produces a separate kind of impact. For NDWA, Ask Aya is a door into something larger than any single negotiation.